**Claude Code fullscreen: can I keep wheel scrolling but kill clicks? And does that restore normal drag-select?**

Yes to the first, no to the second. Setting `CLAUDE_CODE_DISABLE_MOUSE_CLICKS=1` turns off click, drag, and hover handling in fullscreen rendering (a research preview). The wheel and touchpad keep scrolling the conversation, and left clicks do nothing inside Claude Code.

The mouse remains captured, so native click-and-drag selection still requires holding your terminal's key, such as `Option` in iTerm2, `Fn` in Terminal.app, or `Shift` in most other terminals. Right-click and middle-click paste go on working in terminals that support them.

The related variable `CLAUDE_CODE_DISABLE_MOUSE=1` drops mouse capture entirely, wheel scrolling included, and it takes precedence if you set both.